**What is the SonarQube plugin I see listed for Claude, and who makes it?**

SonarQube is a plugin in the Claude plugin marketplace, made by SonarSource. Its stated purpose is to "Automatically enforce SonarQube code quality and security in the agent coding loop." The agent coding loop here means the cycle in which Claude reads files, edits code and continues working, and the plugin brings SonarQube's checks into that cycle. The word "automatically" describes the aim: code quality and security enforcement happens as part of Claude's work on the code. SonarSource, not Anthropic, is the maker named on the listing, which also links to the plugin's source.